`data.id` on a Claude Managed Agents deployment run webhook (beta) holds the run ID. A run's `deployment_run.started` event and its later `deployment_run.succeeded` or `deployment_run.failed` event carry the same value, which lets a handler pair a start with its result. These events come from scheduled runs only; a manual run emits no `deployment_run` events.